Whichever identity sends requests to Claude Models on Google Cloud (Anthropic managed) has to be authorized on the project first. Someone allowed to change the project's IAM policy does this; a developer without that permission asks an admin to do it for their account. With `my-project-id` and `you@example.com` as placeholders, the grant is:

```bash
gcloud projects add-iam-policy-binding my-project-id --member="user:you@example.com" --role="roles/claude.user"
```

The role that it binds to the account is `roles/claude.user`.